**During a traffic spike we got overload errors even though three fallback models were configured. What went wrong?**

*I treated the list as failover for capacity.*

The feature behaved as designed; it isn't capacity failover. Server-side fallback, the Claude API beta enabled by `server-side-fallback-2026-07-01`, has exactly one trigger: a refusal from a safety classifier. The models in `fallbacks` are tried when a request is refused in that way.

A rate limit error or an overload error is not a refusal, so it comes back to you as an error and no fallback model runs because of it. Your client has to retry those requests. Keep ordinary retry handling for rate limits and overload alongside the `fallbacks` field, because the two cover different failures.